When a custom role in a Claude Enterprise organization seems to have no effect on a member, the member's own role is worth checking. Users, Admins, and Owners draw their permissions straight from those roles and not from any custom role. A member starts being governed by custom roles only once the member's role has been set to "Custom."